Getting a tool's schema right on the first attempt matters when an AI agent has to update an assistant's prompt, add a new squad member, run a simulation or pull a call log. Those are among the jobs of Composer, the AI agent on Vapi's voice agent platform, and Vapi CEO Jordan Dearsley said Claude did this more consistently. In his judgment, Claude's function calling under Composer's agentic workloads was meaningfully more reliable than the alternatives Vapi had tested. Vapi's experiments covered Claude Opus, Sonnet and Haiku, and Dearsley's claim was not tied to a particular version.